With `auto` set as the permission policy in Claude Managed Agents (beta), the server's evaluation sends a tool call down one of three paths:

- If the server determines that the call is safe, it is allowed, just as `always_allow` would allow it.
- If the server rates the call high-risk, it is denied.
- If the server reaches no determination, the call waits for your approval, as it would under `always_ask`.